**The dialog vanished and the new policy never arrived**

A QA analyst starts Claude Code, sees a request to approve updated company settings, and an error closes it before she can respond. The session carries on, but the hook her administrator announced isn't running.

Claude Code does not treat an unanswered dialog as consent. With server-managed settings, the central configuration for Claude for Teams and Claude for Enterprise, the outcome is the same in two situations: an interactive session can't show the security approval dialog, or an error closes it before the user answers. Claude Code leaves the delivered settings that need approval unapplied and keeps the last-approved settings.

The question is only postponed. The dialog appears in the next session that can show it, so she can start a new terminal session and approve there to pick up the hook.